`error.details.error_code` is the response body field in which the Claude API's beta Update Work Item endpoint (`POST /v1/environments/{environment_id}/work/{work_id}`) reports its specific errors. Three codes are defined for it: `claude_code_key_creator_not_member`, `invalid_metadata` and `organization_on_hold`. Each one is returned with HTTP status 400. Beyond these, the endpoint can return the general HTTP errors that any method of the API can return.